**Q: I'm building a meeting recorder with Zoom's Windows Meeting SDK. Which error codes relate to recording, video or missing hardware?**

Seven of the global `SDKERR_*` codes fit that description, according to the table in the partner-built Zoom plugin for Claude (Windows guide, SDK v6.7.2.26830).

For recording, `SDKERR_NORECORDINGINPROCESS` (9) means that no recording is in progress, and `SDKERR_NEED_USER_CONFIRM_RECORD_DISCLAIMER` (28) means that the recording disclaimer needs to be processed.

On the media side, `SDKERR_TRANSCODER_NOFOUND` (10) means that the transcoder module is not found, and `SDKERR_VIDEO_NOTREADY` (11) that the video service is not ready.

For devices, `SDKERR_NO_AUDIODEVICE_ISFOUND` (16) and `SDKERR_NO_VIDEODEVICE_ISFOUND` (17) report that no audio device or no video device is found. `SDKERR_HARDWARE_NOT_MEET_FOR_VB` (27) means that the computer doesn't meet the minimum requirements for virtual background.